Getting the Deal Desk workshop app (Claude Managed Agents) running at http://localhost:3000 ends with `cd starter && bun install` followed by `bun dev`. Before that, the resources have to exist. The participant runs `cp .env.example .env` and fills in `ANTHROPIC_API_KEY`. One script then creates the environment, sub-agents, a v1 coordinator without a roster, the memory store and the files, saves their IDs in `.env`, and copies `.env` into each app. That script is `./bin/setup.sh`.